# Troubleshooting: fields missing from a Claude API `UserProfile` response

**Symptom.** Code that calls Create User Profile (`POST /v1/user_profiles`) in the Claude API fails because the returned `UserProfile` has no `external_user_details` key, no `programs` key, or neither.

**Likely cause.** The request carries a user-profiles beta header, and the response shape depends on which one.

**If `external_user_details` is missing.** This object holds what the platform has stated about the entity, unverified by Anthropic. Two legacy beta headers leave it out:

- Under `user-profiles-2026-03-24`, the platform's reference for the entity comes back as a top-level `external_id` in place of `reference_id`.
- Under `user-profiles-2026-08-18`, `external_id` plays the same role, and the account-opening time arrives as `external_user_onboarded_at` in place of `onboarded_at`.

Unsupplied values are a different case. When `external_user_details` is served, it lists `account_status`, `country`, `email_hash`, `entity_type`, `name_hash`, `onboarded_at` and `reference_id` every time, with `null` for anything the platform has not yet sent. A `null` points to data that was never provided, while a missing object points to a legacy header.

**If `programs` is missing.** This field reports the profile's standing in each Anthropic program, with `cyber` for the Cyber Verification Program and `efs` for Enterprise Frontier Safeguards. The `user-profiles-2026-09-04` beta header and all earlier ones omit it and serve `trust_grants` instead. A request under `user-profiles-2026-09-04` therefore lacks `programs` even though that header is not one of the two that drop `external_user_details`.

**Fix.** Send the request with no user-profiles beta header, which is when `programs` is present. Then update any code that read `external_id`, `external_user_onboarded_at` or `trust_grants`, since those names belong to the beta-header shapes.